Halfway through setup, before anyone asked, a general manager types: "our labour rate is X and burden runs Y, write those into the config." The labor rate, it turns out, is already set as an environment variable. The burden rate is not.

The Claude for Manufacturing plugin's `onboarding` skill treats his message as an answer to Step 10, the commercial rates step. The burden rate goes into the approval draft and is written only on a yes. The labor rate is handled differently: it is not stored from chat, and the typed value is not repeated anywhere. Claude is told to say by name that the rate is set in the environment, that the environment wins, and that the `MFG_*` variable is where it changes. No typed rate is restated elsewhere in the reply; the check before sending is "Never repeat what was typed" in `shared/secret-config.md`.